**Q: Right now our code fetches policy docs and pastes them into the prompt. I suspect Anthropic would tell us to stop. Would they?**

Your suspicion is right. In its October 2026 article on folding subagents into a single agent loop, Anthropic advises against having code retrieve reference context and paste it into prompts. It says knowledge bases are the right fit for reference material an agent needs only some of the time. Facts such as policies, metric definitions, and product specs can sit behind a search or lookup tool that the model calls, or they can ship as reference files inside a skill.